**Q: Aren't cancel and delete just two names for the same operation on a message batch? I'm using the Anthropic Python SDK.**

No, they are separate calls with different HTTP methods, paths and return types. Each one takes the batch's ID, `message_batch_id`.

```python
batch = client.messages.batches.cancel(message_batch_id)
# POST /v1/messages/batches/{message_batch_id}/cancel

deleted = client.messages.batches.delete(message_batch_id)
# DELETE /v1/messages/batches/{message_batch_id}
```

Cancelling is a POST to the batch's `/cancel` path, and it returns a `MessageBatch`. Deleting uses the HTTP DELETE method on the batch's own path, and it returns a `DeletedMessageBatch`. A helper function that wraps both operations has to handle two result types: `MessageBatch` from `cancel` and `DeletedMessageBatch` from `delete`.